**Sizing exercise: a 400,000-word archive on Claude Sonnet 5.5**

A local history society wants one request to read 400,000 words of meeting minutes and write a 100,000-word chronicle.

**Step 1: convert words to tokens.** The current Claude tokenizer, introduced with Claude Opus 4.7, packs roughly 555k words (about 2.5M Unicode characters) into 1M tokens. At that rate the minutes come to about 720k tokens and the chronicle to about 180k. Using the ratio for models before that tokenizer, about 750k words per 1M tokens, would understate the input at roughly 533k tokens.

**Step 2: check the input.** Claude Sonnet 5.5 has a 1M-token context window, so 720k tokens fit. The model reads text and images and writes text.

**Step 3: check the output.** The synchronous Messages API caps Claude Sonnet 5.5 at 128K output tokens, which is too few. On the Message Batches API the cap rises to 300k when the request carries the beta header `output-300k-2026-03-24`, and 180k fits under that.

**Step 4: price it.** Base rates are $2 per million input tokens and $10 per million output tokens.

| Part | Tokens | Base price | Batch price (50% off) |
| :-- | :-- | :-- | :-- |
| Input | 720k | $1.44 | $0.72 |
| Output | 180k | $1.80 | $0.90 |
| Total | | $3.24 | $1.62 |

The estimate counts only the minutes and the finished chronicle.

**Step 5: consider dates.** Both the training data cutoff and the reliable knowledge cutoff of Claude Sonnet 5.5 are June 2026. The second term marks the date through which its knowledge is most extensive and reliable, so later events belong in the prompt.